**Q: I pinned Opus 4.1 in Claude Code ages ago, so I'm still on it until I unpin it, right?**

Not if you use the first-party API. Claude Code 2.1.68, released March 4, 2026, removed both Opus 4 and Opus 4.1 from Claude Code on the first-party API. A pin did not preserve either model: anyone who had Opus 4 or Opus 4.1 pinned was automatically moved to Opus 4.6, with no manual switch needed.

The removal was announced for the first-party API specifically, so that is the case it covers. To check whether your installation includes this change, run:

```
claude --version
```

Version 2.1.68 is the one in which the two older Opus models were taken out.